# Porting Log: Moving a Claude Managed Agents Prototype from the CLI to Raw HTTP

*Morning.* The prototype has been driven from the `ant` CLI so far. It uses Claude Managed Agents, Anthropic's managed harness for running Claude as an autonomous agent. Today's job is to rewrite the calls as plain HTTP requests inside our own service.

*First pass.* I searched the old scripts for a beta header and found none. That makes sense, because the `ant` CLI sets it without being asked, as the SDK also does. Hand-built requests get no such help, so the new client adds this to every request aimed at a Managed Agents endpoint:

```http
anthropic-beta: managed-agents-2026-04-01
```

*Design choice.* I kept the header overridable per call. Where a feature's own documentation page spells out different header instructions, that page takes precedence over the default above.

*Midday.* A teammate asked whether choosing another model or platform would move us out of beta. It would not. Beta status holds for all models across the Claude API, Amazon Bedrock, Claude Platform on AWS, and Claude Models on Google Cloud (Anthropic managed). A move to one of those cloud platforms would still need a review, since some features and session behavior differ there.

*Afternoon.* We want to try dreaming later, and possibly MCP tunnels. Our organization does not have HIPAA readiness enabled, so cloud and self-hosted sandboxes needed no application. Those two features are a different matter: they belong to a more limited research preview, and enabling them starts with a request at https://claude.com/form/claude-managed-agents.